**Q: What jobs does Claude actually do inside Emergent's platform, and how big are the apps it writes?**

Anthropic's case study on Emergent says that Claude powers five core functions in the platform. They are code generation, multi-agent orchestration (several Claude instances each taking a specialized task), autonomous debugging, visual testing and architecture decisions. On size, the case study reports that Claude's code generation at Emergent produces complete applications averaging 5,000+ lines. That code spans Python backends, JavaScript frontends and database schemas. The case study does not say which Claude version produced these results.